Two needs call for guaranteed schema conformance on the Claude API. One application wants Claude's reply as structured data, and JSON outputs serve that case. Another wants the inputs that Claude sends to its tools to be validated, which is the job of strict tool use. Both options belong to a single feature, named structured outputs.